**Can I combine `max` effort with thinking switched off on Claude Opus 5? I want top effort without the reasoning step.**

That pairing returns a 400. Claude Opus 5 lets you switch thinking off, but only when effort is `high` or lower. In the Anthropic PHP SDK the setting is:

```php
thinking: ['type' => 'disabled'],
```

Sent alongside effort `xhigh` or `max`, it is rejected. You have to choose: keep `max` (or `xhigh`) in `outputConfig:` and let adaptive thinking run by omitting `thinking:`, or disable thinking and stay at `high` or below. Claude Opus 5 defaults to `high`, so disabling works when you set no effort. This rule is specific to Claude Opus 5; Claude Opus 5.5 and 5.6 reject `disabled` at every effort.